**Values for the SAML fields when connecting Okta to Claude**

Email is the identifier used in Okta's SAML settings for Claude: Name ID format takes the value EmailAddress, and Application username takes the value Email. Two other fields are filled by copying. The SSO setup in Claude's Identity and access settings, called the WorkOS setup flow, provides an ACS URL that goes into Single sign-on URL and an Entity ID that goes into Audience URI. All four entries are made in the Configure SAML tab of the Okta app for Claude single sign-on.